**When I override MCP servers while creating a session, which agents in the setup are affected?**

Two groups take the override directly. In Claude Managed Agents (beta), agent configuration overrides supplied at session creation can replace the MCP servers of the agent that the session runs, and also those of its `self` copies. A `self` copy comes from a `{"type": "self"}` entry in a `predefined_agents` list, which lets copies of the agent do delegated work. Entries referenced by ID are unaffected, so a subagent you listed by its agent ID keeps the servers from its own definition. These lists are part of the `multiagent_20261001` type, which isn't available on Amazon Bedrock.